A chain of Zoom API calls can keep running when the access token lacks permission for a step that is only optional. The step is skipped and recorded in the results, and the remaining steps proceed:

```javascript
results.push({
  name: op.name,
  skipped: true,
  reason: 'insufficient_permissions',
  required_scopes: op.requiredScopes
});
continue;
```

Here `op` is the operation being checked, and only a required operation with missing scopes fails the chain. The partner-built Zoom plugin in Anthropic's knowledge-work-plugins repository recommends this approach in its authorization-patterns reference and names it graceful degradation.